After finishing the "Plugins" lesson in "Claude Code in action" on Claude Academy, a learner has one item left before the completion badge, and it is listed at 3 minutes. The course has no separate quizzes for its four teaching sections. That single closing assessment is titled "Course quiz".